# Decision guide: three ways to get context usage from the TypeScript Agent SDK

An application built on the TypeScript Agent SDK (`@anthropic-ai/claude-agent-sdk`) can learn about context usage by calling `getContextUsage()` in one of two modes, or by sending `/context` as a prompt. The method's optional `detail` argument selects the mode and controls how Claude Code counts each context category. That argument requires Agent SDK v0.3.257 or later.

**Choose `'full'` when each category should be counted through the API.** This is the default, so a call with no argument uses it. Claude Code sends token-counting API requests to count each category. Those requests never show up in the message stream, which means cost tracking that reads the stream won't see them. On the Anthropic API, token counting isn't billed.

**Choose `'summary'` when approximate numbers are enough.** Passing `{ detail: 'summary' }` makes Claude Code answer from the last response's usage plus local estimates. It sends no token-count requests, and the per-category figures are approximate.

**Send `/context` as a prompt when the result should arrive in the message stream.** Claude Code attaches an `SDKContextUsage` payload to the `context_usage` field of the assistant message that delivers the result. The `context_usage` field requires Agent SDK v0.3.232 or later. Its payload type is `SDKContextUsage`, whereas the method returns `SDKControlGetContextUsageResponse`.

```typescript
// q is the Query object that query() returned
const counted = await q.getContextUsage();                        // 'full'
const estimated = await q.getContextUsage({ detail: "summary" }); // v0.3.257+
```

| Route | How the numbers are obtained or delivered | Version condition |
| :- | :- | :- |
| `'full'` (default) | Token-counting API requests per category | Passing `detail` needs v0.3.257 |
| `'summary'` | Last response's usage and local estimates | v0.3.257 |
| `/context` prompt | `context_usage` on the assistant message | v0.3.232 |